**One busy thread keeps the whole session from going idle**

As long as a single thread is `running`, the session that holds it isn't idle, whatever state the other threads are in. A developer who watches these changes sees familiar statuses, stop reasons, and event types, but sees threads switch status at other points than before. That shift in timing, with nothing added to those three lists, is what async tools do to a Claude Managed Agents session (beta header `managed-agents-2026-04-01`).